**A colleague told me the ChartMogul plugin for Claude has benchmarking tools too, and more than one of them. Is that right?**

Your colleague is correct. ChartMogul's listing in the Claude marketplace shows four tools whose names refer to benchmarks: `benchmarks`, `benchmarks_metadata`, `benchmarks_segmented` and `account_retention_for_benchmarks`. Three of them start with the word `benchmarks`, so they sit next to each other in the tool list. The fourth, `account_retention_for_benchmarks`, is easy to overlook because the word comes at the end of its name. These four belong to ChartMogul's MCP server, alongside its tools for revenue metrics, cash flow, churn and cohorts.